A missing `custom_id` on a Claude API Message Batch request built in PHP can come down to one letter's case. Developers used to camelCase may type the key with a lowercase final letter, and the Claude PHP SDK transmits `customId` unchanged, so no `custom_id` reaches the API for that request. The fix is to rename the key in the entry passed to `$client->messages->batches->create()`, using either `customID` or `custom_id`.

```php
// Wrong: goes out as written
['customId' => 'invoice-12', 'params' => [...]]

// Right
['customID' => 'invoice-12', 'params' => [...]]
```